`claude-2.x` and `claude-instant-*` are retired Claude models, and a request that names one returns a 404 whichever version of the `anthropic` Python SDK sends it. Code that still uses the Text Completions API (`client.completions.create()`, removed in SDK 1.x) usually pins one of them. Porting the call to `client.messages.create()` is therefore only part of the job. A pinned model that is still served can stay; otherwise switch to `claude-opus-5-6` so the code runs, and validate the completions-era prompt against the new model.

```python
message = client.messages.create(
    model="claude-opus-5-6",
    max_tokens=256,
    messages=[{"role": "user", "content": "Why is the sky blue?"}],
)
```